**I like keeping the user's very first message pinned at the top of the chat. May Claude's summary block go second?**

Not with on-demand compaction, the Claude API beta (header `compact-2026-09-04`) that summarizes a conversation when your app asks. The `compaction` block must open `messages`. If that first message was part of what you sent for summarization and it still sits ahead of the block, the request returns a 400 with `compaction_block_misplaced`.

Two placements are valid. The block can be an `assistant` message of its own at the start of `messages`, or the first content block of the first message, whether that message is `user` or `assistant`.

Sliding the pinned message to just after the block may avoid the error, but the API then sends it to Claude again. Remove it along with the other summarized messages.